**What `allowedEgressHosts` doesn't check: the app's own connections**

`allowedEgressHosts`, the egress allowlist of Claude Desktop on third-party (3P), isn't applied to connections that Claude Desktop makes for itself. Inference, sign-in, model discovery, telemetry export, and connections to MCP servers all proceed without an entry in the list. The update checks that the sandbox virtual machine performs on its own aren't limited by the list either. The exemption belongs to the app's connections only: a shell command or Claude Code HTTP hook that calls your inference provider still needs that host listed.